**Claude Code blocks an environment or helper credential at startup**

A Claude Code session that authenticates with `ANTHROPIC_API_KEY`, `ANTHROPIC_AUTH_TOKEN` or `apiKeyHelper` will not start on a machine with a login restriction in place. Two settings cause this, each for its own reason. One requires a particular sign-in, which the credential would replace; that is `forceLoginMethod`. The other names an organization, and membership in it cannot be confirmed for an environment credential; that is `forceLoginOrgUUID`, which refuses these credentials even when they come from managed settings. Where it was deployed for Claude Console, the fix is to delete the credential and obtain a saved API key through `/login`.